**Q: How does Kepler keep a small prompt tweak from breaking its answers in production?**

The Kepler team tests every prompt change, model upgrade and context modification against thousands of cases before it goes to production. As Anthropic's April 30, 2026 profile of the financial AI startup describes, automated evaluation pipelines compare Claude's output with known-correct answers at every stage. They check two things: the structured plan and the final computed result. When a test fails, the team can trace whether the issue was in Claude's reasoning, in the context provided or in the downstream execution.